**User-specific templates in the email-agent demo**

User-specific templates are a best practice in the Actions Specification (v2) of the email-agent demo, part of the anthropics/claude-agent-sdk-demos repository. A template defines a one-click chat action through its metadata, parameter schema and handler function. The recommendation is to tailor each template to the user's own workflows, vendors, customers and processes. A template named `send-payment-reminder-to-acme` follows this advice because it targets one task and one company, while a generic `send-email` does not.